Sunita builds custom cabinets and wants to see what each project cost her in labor. She has never told Claude how much she adds on top of wages for the extra cost of employing people.

That add-on is called a burden rate, and the payroll-prep skill in Anthropic's Small Business plugin tells Claude not to invent one or apply a standard multiplier just so job costs look complete. Every job margin in the business inherits that number. The skill notes that a guessed 22% loading makes all the margins wrong in the same direction, which is the hardest kind of error to notice.

Claude is told instead to allocate raw wages to the jobs, label them as raw, ask the owner for their burden rate once, and then remember it.